**Reaching `init completed successfully` with a setup token**

A log whose last line is `init completed successfully` marks a passing setup run for a Docker Compose MCP tunnel in Claude Enterprise. When setup needs a token, or you received a new one, use the command below on the first host, inside the deployment directory. It prompts for the setup token and hands the pasted value to setup as `API_TOKEN`.

```bash
( printf 'Setup token: '; read -rs API_TOKEN; echo; export API_TOKEN; docker compose run --rm -T -e API_TOKEN setup </dev/null )
```